**Decision guide: does the UI5 plugin for Claude fit the task?**

A developer can judge whether the UI5 plugin suits a piece of work by asking a few questions in order. The answers below follow the plugin's own description in the Claude marketplace.

*Is the work in SAPUI5 or OpenUI5?* Those are the two names that the UI5 plugin's description gives for its scope. It is presented as a plugin for Claude and for coding agents doing UI5 development.

*Does a project need to be set up or checked?* Creating UI5 projects is one of the plugin's listed functions, and validating UI5 projects is another.

*Is there a question about an API?* The plugin gives access to API documentation.

*Should the code be linted?* Running the UI5 linter, a tool that checks code for problems, is among the things that the plugin does.

*Is the question about how UI5 code ought to be written?* For that case, the plugin fetches development guidelines and best practices for UI5 development.

When the answer to the first question is yes and any of the later needs applies, the task falls within what the plugin says it covers. The listing is found at claude.com/marketplace/plugins/ui5 under the name UI5, where 1,853 installs were shown. Anyone who wants to read the plugin's source can follow the "View source" link on that page.